Internal model names, and any other model names that are not public, are meant to be caught during pull request review in the anthropics/claude-cookbooks repository. Claude is told to flag every such name that turns up in the files it reviews. The instruction belongs to `model-check`, the command whose stated purpose is validating Claude model usage against the current public models.